Two models are listed as available in the README of Anthropic's support chat quickstart: Claude Haiku 4.5, with the ID `claude-haiku-4-5-20251001`, and Claude Sonnet 4.6, with the ID `claude-sonnet-4-6`. A developer who wants more choices adds entries of the same shape:

```typescript
{ id: "claude-sonnet-4-6", name: "Claude Sonnet 4.6" }
```

These entries sit in `models`, an array of type `Model[]` in the `ChatArea.tsx` file of the Claude Customer Support Agent.